Access to the Spend Limits API is restricted by organization type. The API sets and reads a spend limit for each member and handles members' requests for a higher limit, and it is available only to organizations on a Claude Enterprise plan. Claude Platform organizations, also called Claude Console organizations, cannot use it. Being on a Claude Enterprise plan is therefore the first prerequisite to confirm before writing any integration against its endpoints.